Getting data out of many different sources and apps so that Claude can analyze it is the job of a plugin listed in the Claude marketplace on claude.com. The listing puts the reach of that connection at hundreds of data sources and apps, without giving an exact count. The plugin is Coupler.io, and its page is at claude.com/marketplace/plugins/coupler-io-578a0a.